The history from `events.list(&session.id).auto_pager()` in the Claude Rust SDK is not limited to the events that a client missed. For a Claude Managed Agents (beta) session it also holds events that the client processed before its stream dropped. A reconnecting client has to skip those, and it can do so only if it has kept a record of the event IDs it handled.

```rust
let events = client.beta().sessions().events();
let history = events.list(&session.id).auto_pager();
// Act only on events whose IDs are not in your record.
```